Hannah manages a museum's renovation program. Her project tracker holds dozens of closed and open tickets, and the board wants a paragraph they can read, not a list of tasks. She wonders whether a Claude skill fits this kind of writing.

The status-report skill in the Operations plugin, from Anthropic's anthropics/knowledge-work-plugins repository, names her case among its uses. Its description lists four situations: writing a weekly or monthly update for leadership, summarizing project health with green/yellow/red status, surfacing risks and decisions that need stakeholder attention, and "turning a pile of project tracker activity into a readable narrative." Hannah's need is the last of these, and the same report can also show the board a color for overall health and the decisions waiting on them. She invokes the skill as `/status-report`.